An engineer at a bookstore chain is adding price changes to the store staff's assistant and would rather not re-explain the whole project. In a project for the anthropics/commerce-agents reference, earlier choices are kept in the `## Commerce agent decision record` section of `CLAUDE.md`. The record gives the agent's role, the renderer modes, which backend methods are stubs and the v1 index. For a merchant agent it also gives the approval surface and the `require_host_approval` value.

The commerce-builder plugin's `/add-commerce-flow` command tells Claude to read this record and confirm only what the new flow changes. One step is still required: before wiring any `stage_*` tool, such as `stage_price_update`, Claude has the user restate the approval entries. If the record is missing, Claude asks whether the flow's systems exist and whether each surface renders its components, and offers to start the record with the answers.